A bookkeeping product lets Google Kubernetes Engine (GKE) upgrade its clusters automatically. The team now plans to add the `cma-sandboxes` Helm chart, which gives each Claude Managed Agents (beta) session its own pod, and expects to leave the upgrade habit alone.

The habit has to change, because an automatic move to the next minor version can cause sandboxes to fail. On GKE the chart requires version 1.35, or 1.36.3-gke.1767000 or a later 1.36 version. It also requires a maintenance exclusion that blocks minor version upgrades, set up before the install.

An exclusion is temporary. At the longest, it runs until support ends for the cluster's minor version. The team must upgrade the cluster themselves before the exclusion ends, following "Upgrading a GKE cluster" in the chart's install guide in the `anthropics/anthropic-cli` GitHub repository.